Code w/ Claude 2026 Tokyo was recorded, and the recordings are available to replay. They cover keynotes, demos and conversations with the teams behind Claude. The event's session pages describe this material as "Recorded at Code w/ Claude 2026 Tokyo and ready to replay."